# Configuration Review: A Claude Code Managed Sandbox Policy

An administrator submitted this managed settings draft for Claude Code. It requires Bash sandboxing, in which the operating system limits the writes and network access of Claude's shell commands.

```json
{
  "sandbox": {
    "enabled": true,
    "failIfUnavailable": true,
    "allowUnsandboxedCommands": false,
    "network": {
      "allowManagedDomainsOnly": true
    }
  }
}
```

The submission note says: "With this deployed, everything in Claude Code is confined." The reviewer left four comments.

**1. The note overstates the coverage.** A sandboxing policy's file, host, and credential limits leave out Claude's file and web tools, command hooks, local MCP servers, and other processes. Each needs a separate control, and the draft contains none of them.

**2. File and web tools need permission rules.** Nothing in the `sandbox` object above restricts these tools, because they run outside its limits. If there is a location that Claude's file tools should not open, add a permission rule for it, such as a `Read` deny rule.

**3. Hooks are unaddressed.** Command hooks, the hooks that run a command, execute outside the policy as well. Decide how to handle the `allowManagedHooksOnly` key, which is their dedicated control.

**4. Exclusions remain open to developers.** The draft has no `excludedCommands` list, but developers can add entries themselves, on top of any managed ones. A matching command can run unsandboxed and reach whatever files, credentials, and hosts the developer can reach, whoever wrote the entry. On Claude Code v2.1.285 or later, this draft does cause Claude Code to ignore `excludedCommands` entries in a repository's `.claude/settings.json` and `.claude/settings.local.json` files. That protection concerns repository files, and developers can still add exclusions through their user settings.

The reviewer asked for a corrected note, along with a warning that Bash sandboxing is not a security boundary.